**`client.beta.messages.create` with the `xlsx` skill (Python SDK, beta)**

`client.beta.messages.create` is the Anthropic Python SDK method that the Claude Cookbook Skills tutorial (October 14, 2025) calls to generate an Excel file. The `container` parameter loads the `xlsx` skill, `tools` supplies code execution, which is mandatory with Skills, and `betas` turns on three beta features. `MODEL` defaults to `claude-sonnet-4-6`, and the tutorial needs SDK version 0.71.0 or later.

```python
excel_response = client.beta.messages.create(
    model=MODEL,
    max_tokens=4096,
    container={"skills": [{"type": "anthropic", "skill_id": "xlsx", "version": "latest"}]},
    tools=[{"type": "code_execution_20250825", "name": "code_execution"}],
    messages=[{"role": "user", "content": "Create an Excel file..."}],
    betas=["code-execution-2025-08-25", "files-api-2025-04-14", "skills-2025-10-02"],
)
```

Plain `client.messages.create` is not the right method here, since Skills support depends on the beta one.